**Add > Repository on a Claude Tag bundle**

Selecting **Add**, then **Repository**, in a bundle's **What's in it** section is how an admin grants Claude Tag write access to a skills repository, the GitHub repository that holds the organization's skills. To get there, go to `claude.ai/admin-settings/claude-tag` and open a bundle on the **Bundles** tab under **Claude's access**. Then pick the repository. The Claude GitHub App must already be linked to the GitHub organization.